To inspect a filled-in pitch deck slide by slide, Claude needs images of it, and getting them takes two conversions: PowerPoint to PDF, then PDF to JPEG. The PDF comes from `soffice --headless --convert-to pdf presentation.pptx`, and the images come from `pdftoppm -jpeg -r 150 presentation.pdf slide`, run in that order. This pair of commands opens Phase 4, the validate-and-fix loop, of the pitch-deck skill in Anthropic's anthropics/financial-services repository. Since LibreOffice does the rendering, the skill cautions that a passing slide may still have issues in Microsoft PowerPoint.